**Our gateway treats HTTP 200 as success for streams. With linked billing, can a billing failure hide behind that?**

Yes. In linked billing (Claude Platform OAuth, beta), `linked_organization_billing_unavailable` can cut a Claude API reply after it starts, usually because the customer's credit ran out. On a stream the status is already `200`, so inspect the stream itself.

On `/v1/messages`, look for an `error` event where `error.type` is `billing_error` and `error.details.error_code` is `linked_organization_billing_unavailable`. The Anthropic SDK's class for a `402`, such as `PaymentRequiredException` in Java and PHP, doesn't catch it.

On `/v1/chat/completions`, the final `data:` line carries an OpenAI error object with `billing_error` in `error.code`, and no `[DONE]` follows.